**Questions and answers: Steve Klementowski on Claude at Cyera**

Steve Klementowski is VP of AI at Cyera. The answers below summarize what he said in a Claude customer interview, after a note on the company.

**What does Cyera do?**
Its AI security platform locates and classifies an enterprise's data, producing a map of what is sensitive, where it is kept, and who is able to access it.

**What kind of AI tool was Cyera looking for?**
Klementowski said the company wanted a general-purpose agentic tool, one that would let people solve their own workflows.

**Why extend Claude to the whole company?**
He gave three reasons. Cyera's technical teams already used Claude heavily. Claude Code had started to leak into non-R&D groups, whose members were asking for it. Other tools existed, but there was not much for business users.

**What made the Claude Cowork rollout succeed?**
He named investment in employee enablement first: roughly 20 sessions tailored to departments, office hours twice a week, a person from the AI engineering and data side on call 24/7 for pressing issues, and a day-long livestream showing what Cowork can do. Executive buy-in was also big, he said, and he spoke at a few all-hands meetings so that everyone knew why and when the change was coming.

**What changed for the analytics team?**
"Everyone in the company is doing self-service analytics now," he said. This has helped the team scale, since its focus has shifted from performing analytics toward providing the data and its surrounding context.